**Browser state lost between tool calls, September 2025**

Browser state held by the Playwright MCP server was being dropped after every tool call in September 2025, according to the server's author. The reported cause was client behavior: ChatGPT and Claude.ai each ended the Model Context Protocol (MCP) session once a tool call finished. The report, filed as microsoft/playwright-mcp#1045, appears as supporting evidence for per-tool-call session scoping in SEP-2567, the proposal dated 2026-03-11 that replaces MCP sessions with explicit state handles.